The parent organization is the outermost of the layers in which Claude organizations nest, and it normally comes with Claude Enterprise. One layer down are its linked organizations, which can be Claude Enterprise organizations (for Claude apps such as claude.ai) or Claude Console organizations (for building with the Claude API). A Claude Console organization then holds workspaces: the default workspace and any others that are added. A Claude Console organization can also exist without a parent.